A code review of a Claude API streaming loop in Python might turn up a list of text chunks, a string of tool-input fragments and a usage counter, each updated on every event. None of the three is needed with the `messages.stream()` helper, because the SDK assembles text, tool inputs and usage by itself. The loop can keep printing for display, and the finished result comes from `stream.get_final_message()`. Here `client` is the SDK client.

```python
with client.messages.stream(
    model="claude-opus-5-6",
    max_tokens=64000,
    messages=[{"role": "user", "content": "Hello"}]
) as stream:
    for text in stream.text_stream:
        print(text, end="", flush=True)
    response = stream.get_final_message()
```